**How are async tools toggled on a scheduled deployment, and is there any downside to leaving them on?**

For scheduled deployments in Claude Managed Agents (beta), the `async_tools` field controls whether the deployment's sessions run with async tools. Set it at creation or in an update, shown here in Python:

```python
client.beta.deployments.update(
    deployment.id,
    async_tools={"type": "enabled"},
)
```

Use `{"type": "disabled"}` to switch them off. Don't send `null`; that request gets a 400 error. The downside is cost, since async tools can add runtime and token costs to each run. Every session copies the value when it starts, so a toggle takes effect from the next run. Enabling also returns a 400 if one of the agent's models doesn't support async tools.